A podcast editor has been asked to export an intro clip that a colleague's Windows program will play into Zoom meetings. The export dialog offers many encodings and rates, and he needs to know which ones to pick.

The Zoom plugin's Windows Meeting SDK guide, kept under partner-built/zoom-plugin in the anthropics/knowledge-work-plugins repository, lists the required format for audio sent through a virtual microphone, meaning a custom audio source that stands in for the meeting's microphone. The encoding must be PCM with signed 16-bit little-endian samples. The sample rate must be 8000, 16000, 32000, 44100 or 48000 Hz. The audio may be mono (1 channel) or stereo (2 channels).

An export as signed 16-bit little-endian PCM at 48000 Hz in mono meets all three conditions. A clip at 22050 Hz does not, since that rate is absent from the list.